`anthropic-version` and `request_id` matter at opposite ends of a Claude Enterprise Spend Limits API call. The first is a header that has to accompany every request; the SDK and the `ant` CLI send it for you, while a cURL request must include it explicitly. The second appears in the response body and is the value to give support when reporting a problem. Errors themselves come in the standard Claude API error shape.